Many people at Freedom Forever configure agent skills and workflows through a user interface, and just a handful of developers work in the underlying Claude Agent SDK layer, Anthropic's case study reports. The solar installer arrived at this split by building its own workflow management layer over the SDK, which has become a platform for the whole team. Freedom Forever calls that internal tool its "agent console."